Suppose you want to run `/plugin install <name>@<marketplace>` in Claude Code but can't say which marketplace, or plugin catalog, belongs after the `@`. Two places inside a session help you find it. Browsing **Discover** in the `/plugin` panel lets you look for the plugin by name, and the command that shows which marketplaces you have is `/plugin marketplace list`.